`allowManagedModsOnly`, an administrator option of Claude Code's `sec-default` plugin, lets through a plugin with no hooks module and one whose module scans empty, since neither has a hook or a `$`, the only way a module touches anything. A plugin in a dev-mods folder is handled differently and refused whole. None of its command hooks, MCP or LSP servers, skills, commands, agents, output styles, themes, monitors, settings or `bin/` take effect, though a monitor armed before a later refusal runs on.